Deciding which cells in a single-cell RNA-seq dataset are of acceptable quality depends on agreed metrics, thresholds and ways of reading plots. Best practices for this work, as recommended by the scverse ecosystem, are collected in a reference file that Anthropic publishes in its knowledge-work-plugins GitHub repository. The file sits at `bio-research/skills/single-cell-rna-qc/references/scverse_qc_guidelines.md`, meaning it is part of the single-cell-rna-qc skill of the bio-research plugin.